Polling and diffing is how a real-estate brokerage's developer works out when agents hand their personal plugins to colleagues. A share granted and taken back between two polls never shows up.

The Claude Enterprise Plugins API offers `GET /v1/organizations/plugins/{plugin_id}/shares`, a read-only endpoint that tells who a member has shared their own plugin with. For the moments of change, use the organization's Compliance API Activity Feed. A share given in claude.ai appears there as a `role_assignment_granted` event, and a share withdrawn in claude.ai appears as `role_assignment_revoked`.

These two names do not begin with `claude_plugin_`, so a filter built on that prefix drops them. Adding both to the query lets the brokerage's tool build its timeline from events and keep the shares endpoint for showing the present list.